**Brand new to agents. What mental model should I have for working with a Claude Managed Agents session?**

Think of two flows of events running in opposite directions. Claude Managed Agents (beta) is event-based: your application sends events to the agent, and the session sends events back to your application.

In practice, you open a stream to follow the session and receive its responses. You send events to direct it, which includes interrupting or redirecting it while it runs. When the session pauses for input, you answer it. Outbound, you have `user.*` events and `system.message`. Inbound, you get session, span and agent events that report the session's state and the agent's progress.